**Q: With citations enabled on my documents, I figured every block in Claude's response would have a citations list I could loop over. Is that safe to assume?**

No. In a citation-enabled Claude API response, some text blocks carry citations and others don't. In the Claude Cookbook's example output, the opening and closing blocks had no citations and only the middle one did. The notebook's Python code therefore applies two checks before iterating:

```python
for content in response.content:
    if content.type == "text":
        if hasattr(content, "citations") and content.citations:
            for citation in content.citations:
                print(citation.cited_text)
```

The first check confirms that the block is text. The second confirms that a `citations` attribute exists and holds something. Keep the text of uncited blocks too, since it is part of the answer.